**Many push subscriptions from one MCP client**

A Model Context Protocol client that follows many event subscriptions by push will in practice need HTTP/2 multiplexing, because under HTTP/1.1 every open stream takes up its own TCP connection. The reason lies in how SEP-3415, the Events extension proposal created 2026-10-05, models subscriptions: each has its own long-lived request, and several may run side by side. A new subscription gets a new stream, and dropping one cancels just that stream. Each of these requests is an `events/stream` call.